A recipe app asks Claude to add five ingredients to a shopping list. The developer's code expects five tool calls and occasionally finds four, with nothing in the error logs.

The app uses strict tool use on the Claude API, meaning its tool definition sets `strict: true` so that Claude's inputs follow the tool's JSON Schema. A strict call might still fail to match that schema, or it might name a client tool that the request never included. On models later than Claude 5.5, the response can then contain fewer tool calls than expected, and no error is raised.

A missing error therefore doesn't prove that every intended call arrived. The app should look at the `tool_use` blocks actually present in the response content and check them against what the user asked for, instead of assuming a fixed count.